To see what a heavy Claude Enterprise user's consumption is made of, read the separate counters on that user's row. Input processed without the cache is in `uncached_input_tokens`, input for cache creation is in `cache_creation`, input read from the cache is in `cache_read_input_tokens`, and generated tokens are in `output_tokens`. Request counts appear in `requests` and web searches in `server_tool_use.web_search_requests`. The figure covering every token type, which ranks users unless `order_by` is changed, is `total_tokens`. All of these come from the legacy `GET /v1/organizations/analytics/user_usage_report` endpoint, which requires the `read:analytics` scope.